**`Session idle: end_turn`**

`Session idle: end_turn` is the last line that the Python async tools tutorial client for Claude Managed Agents (beta) prints when the agent's turn is over. The client, which runs a custom `deploy` tool in the background while messaging the agent, produces the line from a `session.status_idle` event on the session's event stream:

```python
case "session.status_idle":
    if event.stop_reason.type != "requires_action":
        print(f"Session idle: {event.stop_reason.type}")
        break
```

When `event.stop_reason.type` is `end_turn`, the program prints that line and leaves its event loop.